A hospital network is building a tool that summarizes discharge notes with the Claude API. The notes hold protected health information (PHI), and the network's lawyers want to negotiate the contract terms instead of accepting a standard agreement as written.

The arrangement they need is HIPAA readiness, which rests on a Business Associate Agreement (BAA) with Anthropic. Eligible organizations can enable it themselves in the Claude Console, but that route uses Anthropic's standard BAA. An organization that requires a negotiated or custom BAA contacts the Anthropic sales team at `claude.com/contact-sales`. On this path, Anthropic executes the BAA and enables HIPAA readiness for the organization.

Once signed, that BAA is the official source of truth for which features are covered, so the developers check it before sending discharge notes through any feature.